A scheduled job that divides spend by cap to flag Claude Enterprise members near their limit might one day compute 0 percent for a heavy user. The request succeeded, and nothing in it failed visibly. A likely explanation is that the spend reading was temporarily unavailable, a case in which the Spend Limits API returns the string `"0"` in place of an error. The affected field is `period_to_date_spend`. Its zero does not prove that the member has been idle, so the job should treat the number as informational.